Six tools appear on one music and podcast listing in the Claude marketplace on claude.com. Two have "library" in their names: `add_to_library` and `Remove_from_library`, the second spelled with a capital R. The remaining four are `search`, `fetch_tracks`, `create_playlist` and `get_currently_playing`. Together they form the tool list of the Spotify plugin for Claude.